An operations lead uploads his plant's floor plan and expects a finished map in the next reply. He gets a proposal and a question instead. The daily-production-report skill in Claude for Manufacturing sets up the floor layout in "two turns, never one", the same rule found in its `onboarding` skill and in `shared/approval-gates.md`. Turn 1 shows the proposed layout and asks; turn 2 saves it. His yes covers the matches that were shown, with both spellings (the drawing's label and the asset name in the data), and nothing else. The setup turn is attended, so a person has to be there, and it happens once per site. It runs when the user attaches a floor plan, or asks for a floor view when no layout is on file.